# Code review: a team cheat sheet for the Claude Code VS Code extension

A teammate proposed this cheat sheet, and several lines need correcting:

```text
1. Review Session Changes: edit every file changed this session
2. Accept / Reject Change at Cursor: any extension version
3. Add Cell to Chat: copies the cell's code only
4. Resolve Merge Conflicts: fixes conflicts on click
5. Rename Session Tab: renames any session
```

**Line 1.** The diff tab that Review Session Changes opens is read-only, and it covers files that Claude edited in the session. It skips some files, such as those changed only by shell commands. Add that it needs Claude Code v2.1.334 or later and is unavailable in terminal mode, where the Claude Code CLI replaces the chat panel.

**Line 2.** The minimum is extension v2.1.275. While you review a proposed edit one change at a time, Accept Change at Cursor keeps the change at the cursor and Reject Change at Cursor reverts it. Neither has a shortcut.

**Line 3.** The command also adds the cell's text output or error and an @-mention of the notebook to the prompt box. It requires v2.1.331 or later and has no shortcut.

**Line 4.** What the command does is place a conflict-resolution request in the prompt box. List v2.1.331 as the minimum, and say where the button is: a conflicted file's **Editor Toolbar**, or **Merge Changes** in Source Control.

**Line 5.** It renames the session in the active Claude tab. Add its two companions, which target the same session: Add Session Tab to Group (a session group you pick or create) and Mark Session as Unread (in the sessions list). All three start at v2.1.257.